# Decision guide: stop or keep reading a Claude Managed Agents stream?

A client following dynamic workflow runs in a Claude Managed Agents (beta) multiagent session faces the same question at each status event: is the work over? The answer depends on the event type, the stop reason, and whether any run is open, meaning created and not yet ended.

| Event | Condition | Action |
|---|---|---|
| `workflow_run.status_ended` | any | Record the outcome and keep reading |
| `session.status_idle` | `end_turn`, no run open | Stop, because the work is done |
| `session.status_idle` | `end_turn`, a run open | Keep reading |
| `session.status_idle` | `budget_reached` or `retries_exhausted` | Handle in your own code |
| `session.status_terminated` | any | Stop |

The end of a run is informative without being final. The event tells you which run finished through `event.workflow_run_id` and how it finished through `event.result.type`. The agent then takes a turn on the run's ending notice and may start another run, so the client waits for a qualifying idle.

In the Python SDK, the stream comes from `with client.beta.sessions.events.stream(session.id) as stream:` and is consumed by an ordinary synchronous `for` loop. The status rows of the table become these cases:

```python
for event in stream:
    match event.type:
        case "workflow_run.created":
            open_runs.add(event.workflow_run_id)
        case "workflow_run.status_ended":
            open_runs.discard(event.workflow_run_id)
            print(f"Run {event.workflow_run_id} ended: {event.result.type}")
        case "session.status_idle":
            if not open_runs and event.stop_reason.type == "end_turn":
                break
            # Any other idle: still waiting. Handle budget_reached and retries_exhausted here.
        case "session.status_terminated":
            break
```

`open_runs` starts as an empty `set[str]`. A tool branch uses the same `match`, written with a guard: `case "agent.custom_tool_use" if event.evaluated_permission == "allow":`.